Anthropic Ruby SDK version 0.1.0-alpha.1 (anthropic-sdk-ruby, 2025-04-08) carried several breaking changes to the shape of its interface. Models under deeply nested resources became nested themselves. Path params that were not in the last position were pulled into the params argument. The error hierarchy became flatter, request options signatures were improved, const enums were supported, and top-level type aliases to relocated classes were removed.